**Questions and answers: tool support in the Anthropic PHP SDK**

**When did computer use and browser use toolsets appear?**
Both were added to the Anthropic PHP SDK in 0.43.0, dated 2026-08-20. That release also added tool configuration for Claude Managed Agents toolsets and announced general availability (GA) for the Files and Skills APIs.

**Which releases relate to changing tools during a conversation?**
Two releases do. Tool addition/removal blocks and `tool_change` events shipped in 0.40.0 on 2026-07-24. The beta named `mid-conversation-tool-changes-2026-07-01` followed in 0.41.0 on 2026-08-06.

**Which release supports `code_execution_20260120`?**
Support for that tool was added in 0.30.0 on 2026-06-18, even though the date in its name is from January.

**And the 20260318 web fetch tool?**
It arrived in 0.32.0 on 2026-06-29. Between those two tool releases, 0.31.0 (2026-06-24) added `system.message` streaming events and tagged the `BetaToolRunner` for the `x-stainless-helper` header.

**Why does the advisor tool have two dates?**
Version 0.13.0 (2026-04-09) added the beta advisor tool. Version 0.41.0 listed advisor tool support again, alongside session budgets, pinned inference location and skills auto-loading from GitHub.

**Are there helpers for Model Context Protocol (MCP) tools?**
MCP tool helpers were added in 0.18.0 on 2026-05-04.

**What else arrived in April and May 2026 that a tool-using application might want?**
Token budgets and `user_profiles` were added in 0.16.0 (2026-04-16), and the cache diagnostics beta was added in 0.22.0 (2026-05-13). Cache diagnostics reached GA later, in 0.52.0 (2026-09-28).